A civic tech group turns long council meeting transcripts into JSON lists of motions and votes, streamed from Claude Opus 5.6. Their proxy closes any connection that stays quiet for 20 seconds, a setting chosen when the app streamed plain prose. Long meetings now disconnect midway.

The request uses structured outputs, the Claude API feature that holds a reply to a JSON schema. Streaming works with it, but the rhythm differs: structured outputs stream in larger pieces, and during a long pause the stream's pings can be 30 seconds apart. A 20-second idle timeout can therefore cut off a stream that is still working.

The group raises the idle timeout on the proxy and in its client to leave room for 30-second gaps. Once the stream finishes, the code checks `stop_reason` and parses the JSON from the last `text` block at `end_turn`.